**Does `--prune` delete things or archive them?** *I'm cleaning up an `ant apply` project: one skill directory removed, one environment file renamed. I want to know what happens before I run it.*

It depends on the kind of Claude API resource. `ant apply` with `--prune` deletes a skill, and it archives any other kind, such as an agent, environment or deployment.

Without the flag, both leftovers survive. Deleting a file only triggers a warning, and the resource stays where it is. A rename declares a new resource, so the renamed file gets a new environment while the old environment remains until you prune.

In your cleanup, a pruning run deletes the removed skill and archives the old environment:

```bash
ant apply --prune .
```